A hobbyist who designs tabletop miniatures wants a custom dragon figure for her next campaign. She has no sculpting experience, and the finished figure has to come out of her home 3D printer. She also hopes to reuse the creature later as a moving character in a small video game she is building with a friend.

Meshy, a plugin listed in the Claude marketplace at claude.com/marketplace/plugins/meshy, covers both goals. It is marked "Anthropic verified" and works through the Meshy AI API. According to its listing, the plugin generates 3D models, textures and images, which addresses the dragon's shape and surface. It prepares models for 3D printing, which suits the tabletop figure. It also rigs and animates characters. Rigging means giving a model an internal skeleton so that it can be posed and moved, which is the step the game version would need.